Starting a Claude Code cloud session fails with a 401 when the server rejects the Claude login that your machine sent. An expired or revoked login is the usual cause. Signing in through `/login` and then launching the session again is the fix. The error line opens with the server's own reason if it supplies one, and otherwise it reads:

```text
Claude login not accepted · Run /login, then try again
```